**A default ceiling for automated jobs**

A build administrator named Greta oversees twenty scripts that call Claude Code. A few run far longer than expected because Claude keeps working step after step. She wants one ceiling for all of them without editing each command line.

Those steps are agentic turns, and the environment variable `CLAUDE_CODE_MAX_TURNS` caps them when no explicit limit is passed. It is equivalent to the `--max-turns` flag. Greta sets it in the shell that launches the scripts:

```bash
export CLAUDE_CODE_MAX_TURNS="25"
```

A script that needs a different limit can still pass `--max-turns`, which takes precedence when both are set.

Claude Code is strict about the value. Anything that is not a positive integer, such as `0` or `unlimited`, is rejected at startup with an error instead of being treated as no cap.